**An upload whose attachments are not read**

Diego, a build engineer at a Claude Enterprise company, attaches every file to his cURL command, yet the server does not pick them up. His form fields look like `-F 'files=@SKILL.md'`.

The cause is the part name. Create Plugin, the `POST /v1/organizations/plugins` endpoint of the Claude Plugins API, expects each file part in the `multipart/form-data` body to be named `files[]`, with the brackets. A part named plain `files` is not read. The cURL pattern is:

```
-F 'files[]=@SKILL.md;filename=skills/review-pr/SKILL.md'
```

Here `@SKILL.md` is the local file, and `filename=` gives its path within the Plugin. Diego repeats the flag once per file and includes the required manifest, `.claude-plugin/plugin.json`. The endpoint is for Claude Enterprise organizations only, excluding those with HIPAA readiness enabled.